Before opening the Claude apps gateway to 2,000 engineers, an SRE wants to flood it with traffic, but she doesn't want those requests to reach a model provider. Her plan was to build a fake provider endpoint.

The `load_test_mode` block in `gateway.yaml`, which needs Claude Code v2.1.282 or later on the gateway server, replaces that work. With the mode on, the gateway builds and signs each provider request as usual, discards it, and streams a canned reply through its normal response path. The reply is filler text whose opening sentence says it is canned.

She must never turn this on for a gateway that developers use, because every request gets the canned reply and no model is called. Two signals show the mode is active: the gateway logs a `load_test_mode is on` warning at boot, and each `inference` audit event is marked `load_test: true`.